**Q: My platform works with Anthropic's eligibility lists. How do I get the actual file for a given version through the Claude API?**

Use the Download Eligibility List endpoint: `GET /v1/user_profiles/eligibility_lists/{eligibility_list_id}/content`. It downloads the file that belongs to one version of an eligibility list, and the ID in the path, which starts with `elst_`, selects that version.

Access is restricted. Only platforms that Anthropic has approved for this can call the endpoint, so having a Claude API key is not enough by itself. The endpoint is also in beta, which means each request has to carry `platform-efs-attestation-2026-11-05` in the `anthropic-beta` header.